# Reference card: where client-side fallback is supported

Client-side fallback is SDK middleware that retries a refused Claude request on the next model in a developer-chosen list. Its status is beta.

**API surface.** Only the Messages API has it, and the middleware handles calls to the SDK's beta Messages methods. Managed Agents is excluded, so a refused turn there needs different handling.

**SDK languages.** C#, Go, Java, PHP, Python, Ruby and TypeScript all include the middleware.

**Platforms.** Each of these offers the feature in beta:

- Claude API
- Amazon Bedrock
- Amazon Bedrock (bedrock-runtime)
- Claude Platform on AWS
- Claude Models on Google Cloud (Anthropic managed)
- Claude Models on Google Cloud (Google managed)
- Microsoft Foundry

**Models.** Twelve models support it.

| Family | Supported model IDs |
|---|---|
| Fable | `claude-fable-5-2`, `claude-fable-5-1`, `claude-fable-5` |
| Mythos | `claude-mythos-5-2`, `claude-mythos-5-1`, `claude-mythos-5` |
| Opus | `claude-opus-5-6`, `claude-opus-5-5`, `claude-opus-5` |
| Sonnet | `claude-sonnet-5-6`, `claude-sonnet-5-5` |
| Haiku | `claude-haiku-5-5` |

**Who it is for.** Support alone doesn't make it the right choice. The feature fits a project that calls Claude through an SDK on a model or platform where the API can't do the retry. It also fits developers who want to select the fallback models themselves and hold each conversation on the model that answered. Where server-side fallback is available, that option is preferred, because it completes in one request instead of two.